Picture an organization with three workspaces that carries traffic for Enterprise Frontier Safeguards (EFS) customers, on Claude Platform, Claude Platform on AWS, or Claude Models on Google Cloud (Anthropic managed). EFS is turned on in the first workspace only. The first workspace permanently gains a Compliance API record of access to its data by Anthropic personnel, while the second and third get no records unless that recording was already on organization-wide. Access Transparency, the feature behind the record, turns on one workspace at a time in this organization.